The `code_execution_tool_result` block reports the outcome of Claude's script in programmatic tool calling, the Claude API feature for calling tools from a code execution container (`code_execution_20260120` or later). It appears when all tool calls are satisfied and the code completes:

```json
{
  "type": "code_execution_tool_result",
  "tool_use_id": "srvtoolu_xyz789",
  "content": {
    "type": "code_execution_result",
    "stdout": "Analysis complete. Top 5 customers identified from 847 total records.",
    "stderr": "",
    "return_code": 0,
    "content": []
  }
}
```

Its `tool_use_id` is the `srvtoolu_` ID of the code execution. The nested `code_execution_result` object holds `stdout`, `stderr`, `return_code` and `content`.